"What time does the warehouse close?" is a one-line question, yet a logistics company's operations agent sends the description of every function it could ever call along with it. Two levers on Claude Platform shrink that overhead without changing latency.

Input trimming means removing tokens the task does not need. In Anthropic's tests it took a further 21% to 26% off a small triage agent's bill.

Tool search lets tool definitions be deferred instead of loaded up front. Anthropic measured a 45% saving with 500 tool definitions attached, and 20% from deferring a GitHub MCP server's toolset. It has no quality cost for tools the task never needs, and accuracy with tool search stayed in the same range as without.

In the recommended order, the developer trims input after enabling prompt caching, then adds tool search, and measures cost per task on real traffic.